The `type` value of an enum field in a Model Context Protocol (MCP) `elicitation/create` form shows how many choices the user makes. Under schema version 2026-07-28, `"array"` marks a multiple selection, described by `TitledMultiSelectEnumSchema` or `UntitledMultiSelectEnumSchema`, so any default is written as a list such as `["Red", "Green"]`. A `type` of `"string"` on an enum field marks a single selection, described by `TitledSingleSelectEnumSchema` or `UntitledSingleSelectEnumSchema`, so any default is a lone string such as `"Red"`. All four schemas allow `default` to be omitted.